**Running `try_checkpointing.py` or `try_checkpointing.ts` (Claude Agent SDK)**

`try_checkpointing.py` and `try_checkpointing.ts` are the Python and TypeScript scripts of the Claude Agent SDK's file checkpointing example. Each asks the agent to add doc comments to a utility file, `utils.py` or `utils.ts`, and then offers to rewind. Run the script from the directory that holds the utility file:

```bash
python try_checkpointing.py
```

```bash
npx tsx try_checkpointing.ts
```

Open the utility file in your IDE or editor beforehand. It updates in real time as comments are added and returns to the original when you choose the rewind.